After opting in to let Anthropic use his voice data, a landscaper named Dele noticed that some of his spoken chats with Claude ended with a question about sharing and others ended with nothing. He wanted to know what happened to the audio when nobody asked.

Anthropic keeps only the voice audio that a user chooses to share. Dele has "Ask each time" selected, so a recording is held temporarily, usually for less than a day, until he decides. If he taps "No thanks" on the sharing card, the recording is deleted. If no card appears, it's also deleted. The exception is "Always allow," which shares eligible conversations automatically. Voice recording sharing currently works only in Claude for iOS and Android, on Free, Pro, Max, and Ultra plans.